Where do the model name and the prompt go? That question stalls a Go developer building a snow-plow routing service that should let Claude call two tools and hand back one summary.

In Claude's Go SDK, the tool runner (beta) handles the cycle of tool calls and results. `NewToolRunner` takes the `[]anthropic.BetaTool` slice first and an `anthropic.BetaToolRunnerParams` second. The request fields sit one level deeper, in a nested `BetaMessageNewParams` value. Here `getWeather` and `listRoutes` are the service's tools.

```go
client := anthropic.NewClient()
ctx := context.Background()
runner := client.Beta.Messages.NewToolRunner(
	[]anthropic.BetaTool{getWeather, listRoutes},
	anthropic.BetaToolRunnerParams{
		BetaMessageNewParams: anthropic.BetaMessageNewParams{
			Model:     anthropic.ModelClaudeOpus5_6,
			MaxTokens: 1024,
			Messages: []anthropic.BetaMessageParam{
				anthropic.NewBetaUserMessage(anthropic.NewBetaTextBlock("Which routes go first tonight?")),
			},
		},
	},
)

finalMessage, err := runner.RunToCompletion(ctx)
if err != nil {
	log.Fatal(err)
}
```

`RunToCompletion(ctx)` returns two values, the final message and an error, so the service checks `err` before reading `finalMessage.Content`.